**Q: Code review question. Our Java session setup for Claude Managed Agents has both `addVaultId` and `authorizationToken` for GitHub. Isn't one of those a duplicate?**

They are two distinct credentials. The vault, a store of credentials that you attach to the session, holds the GitHub MCP (Model Context Protocol) credential. The token on the repository resource is the GitHub token for the repository being mounted.

```java
SessionCreateParams.builder()
    .agent(agent.id())
    .environmentId(environment.id())
    .asyncTools(BetaManagedAgentsSessionAsyncToolsEnabledParams.builder().build())
    .addVaultId(vault.id()) // GitHub MCP credential
    .addResource(BetaManagedAgentsGitHubRepositoryResourceParams.builder()
        .url("https://github.com/org/repo")
        .mountPath("/workspace/repo")
        .authorizationToken("ghp_your_github_token") // repository token
        .build())
    .build();
```

In the beta Java API, the repository token is later rotated with `client.beta().sessions().resources().update(...)`.